A founder at a ten-person startup has three chores competing for Friday afternoon: making sense of what customers have been saying, working out what to build over the coming months, and handling the routine upkeep around the product plan. He wonders whether one add-on for Claude is aimed at all three.

The Productboard connector in the Claude marketplace is presented for that set of jobs. Its one-line description reads: "Analyze customer feedback, develop your product roadmap, and automate product ops with Claude." Productboard is the platform where teams capture feedback, plan features and initiatives, and write specs, and the connector lets Claude work directly with that data.

The listing illustrates product ops with recurring tasks such as creating status updates and flagging stale features, which Claude takes on when the connector is paired with a scheduled agent. A workspace admin has to enable MCP access in Productboard beforehand.